**Q: Where does the productivity plugin's `update` skill pull my assignments from? And what if I haven't connected anything?**

The skill, part of anthropics/knowledge-work-plugins, tells Claude to check two kinds of task source. One is a project tracker such as Asana, Linear or Jira, if an MCP connection to it is available. The other is GitHub Issues, if you are in a repo, using this command:

```bash
gh issue list --assignee=@me
```

From whichever sources exist, Claude is to fetch the open or in-progress tasks assigned to you and compare them against `TASKS.md`, the plugin's task list. With no sources available, the skill skips the sync and goes straight to the next step, triaging stale items.